**I've unzipped the Zoom Meeting SDK for Windows and I'm not sure where all these files should live in my project. Is there a recommended layout?**

Yes. The Windows Meeting SDK skill in the partner-built Zoom plugin (Anthropic's knowledge-work-plugins repository) puts an `SDK` directory inside your app folder, with `x64` and `x86` subfolders. Each subfolder has `bin` for DLL files and dependencies, `h` for header files and `lib` for `sdk.lib`. Your `.cpp` file, `.vcxproj` file and `config.json` sit beside `SDK`.

```
your-project/
  YourApp/
    SDK/
      x64/
        bin/
        h/
        lib/
      x86/
        bin/
        h/
        lib/
    YourApp.cpp
    YourApp.vcxproj
    config.json
```

Copy the files in with one `xcopy` per architecture:

```cmd
xcopy /E /I sdk-package\x64 your-project\YourApp\SDK\x64\
xcopy /E /I sdk-package\x86 your-project\YourApp\SDK\x86\
```